Each Claude model has a default for how much earlier reasoning stays in the context, and that default doesn't always fit the application. One team on Claude Sonnet 5.6 may want less than every earlier turn retained, while another on Claude Haiku 4.5 may want more than the turn in progress. Both needs are met by the same Claude API feature, which also applies to progress updates. That feature is called thinking block clearing.